The tool runner, the beta Claude SDK helper that automates the tool-use loop, accepts several changes while it is running. You can change the output token limit during the loop. Depending on which SDK you use, you can also append messages, retry a turn, or edit a tool result before it is sent for the first time. Shortening the history is done by compacting the conversation.